"What breaks if we shorten token expiry from 24 hours to 15 minutes?" is a question that calls for reasoning about architecture instead of direct debugging. So is "Think through concurrency issues if two users trigger checkout simultaneously." Given prompts like these, Anthropic says, Claude works through the problem systematically, spots race conditions and proposes mitigation strategies. Both prompts appear in the Claude Code part of Anthropic's October 2025 article "Fix software bugs faster with Claude."